An outside bookkeeper handles the accounts of an Estonian wholesaler that runs on the Arfiti ERP. Every month he has to produce the value-added tax filing, and he asks which file formats he could get and whether anything checks the figures before he closes the period.

Arfiti Estonia, a plugin in the Claude plugin marketplace and the Estonia country pack for the Arfiti ERP, addresses this. Its listing says it covers the monthly VAT return in two forms: a KMD2 CSV file, and XML validated against an XSD (an XML schema definition) with the KMD INF annex. For the check he wants, the listing names a pre-close validation gate. The EC Sales List appears in the same listing as part of the VAT return coverage.